A contributor writes a feature for the `ant` CLI that shows an agent session's messages in the terminal, and he prints the text exactly as it arrives.

A reviewer following `REVIEW.md` in anthropics/anthropic-cli reports this as Important. The rule covers text from an agent session's events, an input file or any API field, not only a name. Such text must not be printed to the terminal without one of four tools: the `termsafe` package, `render.Escape`, `timeline.Sanitize` or the `%q` format verb.

The contributor recalls that the same file discourages new runtime checks of API responses. `REVIEW.md` answers that directly: "Escaping for display is not a runtime check of the value".

Listing his file in `unescapedOutputFiles` in `internal/termsafe/termsafe_test.go` is no way around it, because a file added to that list is also reported as Important.